For a payroll product, an engineer wrote a script that searches agent logs for words such as "password" and "export". It produces long lists of matches and says nothing about what happened or what to change. The agents run on a self-hosted Claude Managed Agents server.

Risk detection on that server has Claude review the sessions each day. It checks a number of risk categories, including these four:

- data exfiltration
- credential misuse
- prompt injection
- sandbox escape

The results come as findings. Every finding has three parts: what the agent did, the evidence, and a recommended fix. The payroll engineer can turn on risk detection for the agents, run a first check, and then open a finding to read the act, confirm it against the evidence, and consider the suggested fix.